The `id` of an interrupt event may be empty in the current implementation of Claude Managed Agents. Troubleshooting a `user.interrupt` therefore relies on two other clues: the event's `processed_at` timestamp and the IDs of the events around it. One case offers nothing to look for. An interrupt sent while the session is paused at its budget cap is never persisted, so no timestamp or neighboring ID will locate it.